# Help desk ticket: "No way to create a Claude API key for our build service"

**Request.** A developer writes that their build service needs a Developer API key, the secret that lets code call Claude. They want the key to act as a service account. They signed in to the Claude Console, but the button they expected is disabled.

**Support reply.**

First, confirm the location. Developer API keys are created on the API keys page of the Claude Console, `platform.claude.com/keys/api-keys`, using **Create key**.

If you are on that page and **Create key** is disabled or absent, there are two likely causes. Your role might not allow key creation, or an organization admin might have turned key creation off. An admin in your organization is the person to ask about either one.

Getting the button back won't finish the job, though. A service account key is one whose **Linked account**, the setting for who the key acts as, is a service account. Only organization admins can pick a service account there, so an admin has to create this particular key unless you are one.

For whoever creates it: after **Create key** is clicked, the dialog may open with other ways to connect. Clicking **Somewhere else** moves on to naming the key and choosing its settings.

Also consider whether the build service needs a key at all. Claude Platform has authentication methods that don't use one, and they are worth comparing before the admin creates anything.

**Status.** Passed to an organization admin, who will check the role and the key creation setting.